**Is there a way to make Claude Code look up my AWS credentials fresh for each call to Amazon Bedrock, with no reuse of what it found earlier?**

Set `CLAUDE_CODE_SKIP_AWS_CRED_CACHE=1`:

```bash
export CLAUDE_CODE_SKIP_AWS_CRED_CACHE=1
```

By default, Claude Code resolves the AWS default credential provider chain once and reuses the result from memory. With this variable set, it resolves the chain for every API request. There is a second effect to know about: the 60-second timeout belongs to the resolve that fills the cache, and with caching skipped, each API request resolves the chain without that limit. An Amazon Bedrock API key never uses the chain or the cache.